**All I see in Claude Science transcripts from the Compliance API is `repl` calls. Where did the connector activity go?**

It is inside those calls. Claude Science invokes connectors (MCP servers) from code that it runs through its `repl` tool, so no block in the local session transcript is named after a connector. Each call appears in the code within a `repl` `tool_use` block's `input`, for example `host.mcp("<server>", "<tool>", ...)`. Connector output reaches the matching `tool_result` only where that code printed it.

Parse the `input` string and match on the code rather than on a tool name. Pass `tool_use_input_max_bytes=-1` so long code is returned up to the server maximum instead of being cut at the 10,000-byte default before the connector call. The endpoint is for Claude Enterprise organizations.